# One Claude agent session, followed from setup to compaction

This walkthrough tracks a coding agent on the Claude Messages API and notes what protects its prompt cache at each stage.

**Before the first request.** The developer either uses automatic caching, which chooses breakpoints itself, or gives Claude Code's bundled Claude API skill this prompt:

```text
/claude-api add prompt caching to this integration
```

On Anthropic's measurement code, the skill placed one breakpoint on the system block and one on each of the two newest user turns.

**Turn 12.** The app resends turns 1 to 11 exactly as first sent. Their status lines are out of date, but they stay, because rewriting them would break the byte-exact prefix match.

**Turn 30.** The user sets a new coding convention. The app sends it as a mid-conversation system message, having checked that the model supports one. Editing the system prompt would invalidate the cache; at about 100,000 cached tokens, Anthropic measured that edit at roughly 25 to 50 times the cost (up to $1.26 USD versus up to $0.026 USD).

**Turn 45.** The agent needs another tool. Its model runs the prefix check, under which an edit to `tools` can get a 400 error. The app adds the tool in a message through the add, remove, or turn off tools feature, which is in beta.

**Turn 60.** Compaction triggers, so the session stops carrying its whole history. One unavoidable cache-invalidating change, to the `speed` setting, has been waiting. The app holds it back on this request, which still carries the full conversation and would rewrite it to the cache.

**Turn 61.** The change goes out on the first request after compaction, the cheapest point. System prompt and `tools` edits stay off this request too, since prefix-check models can still reject them here.